Pulling a page's text out of a streamed Claude Messages API response means going several levels down. The text sits in `data`, within a `source` shaped like this for a text page:

```json
{"type": "text", "media_type": "text/plain", "data": "Article content..."}
```

That `source` belongs to a `document`, which is nested in a `web_fetch_result` object next to the fetched `url`. The `web_fetch_result` is in turn the `content` of the outermost piece, the web fetch tool's `web_fetch_tool_result` block. To tell which call produced it, compare the block's `tool_use_id` (such as `srvtoolu_xyz789`) with the `id` of the earlier `server_tool_use` block.